Greta administers Claude for a school supplies distributor and prefers that staff sign in to sites fresh inside the Claude desktop app rather than carry logins over from other browsers. She changed a setting ten minutes ago, yet a warehouse manager still sees the option.

The setting governs cookie import for Claude's built-in browser on Team and Enterprise plans. To allow or block it, go to **Organization settings > Capabilities** and, under **Built-in browser**, turn **Import cookies from other browsers** on or off. That setting appears only while **Built-in browser** is on, so an administrator who can't find it should check the parent switch first. The manager's lingering option has a simple explanation: a change can take up to an hour to reach a desktop app that is already running.